The automated review design in Claude's Enterprise Frontier Safeguards drew a qualified endorsement from Salesforce's Meir Amiel in an interview Anthropic published on December 18, 2026. He called it "meaningful progress toward the kind of architecture enterprises need," one that advances safety while preserving customer privacy and control. Amiel then added a caveat, saying there is still more work to do to meet the full trust expectations of some organizations, though he considered it an important step forward.